Marta bakes sourdough for a weekend market and has decided she needs a website where regulars can order ahead. She already uses Claude to draft her recipe cards and wonders whether the same chat could help with the site, the web address and the upkeep.

The Claude marketplace on claude.com lists a Wix connector for this kind of job. Its tagline reads: "Create a website or online store, get a domain, and manage it all on Wix". That line names each thing Marta wants: an online store, a domain of her own, and one place to manage both. To connect it, she opens the listing at https://claude.com/marketplace/plugins/wix-connector and selects "Add to Claude", a link that opens in a new tab.